**The program printed a line, but nothing shows**

Printing text isn't enough to make the status line appear above the message box in Claude Desktop on third-party (3P). The installed status line program also has to exit with code 0, since every other code makes the app hide whatever was printed. To learn which code the program returned, search `main.log` in the logs directory on the user's device for `sessionStatusLine` and read the entry containing `ended with exit code`.